# Worked example: from vendor agreement to negotiation plan with Claude

A startup is about to sign a vendor services agreement for a marketing automation platform. Its operations lead opens a chat with Claude and supplies three inputs: the contract, the business context ("We're a Series B startup with limited budget flexibility"), and the team's worries, which are getting locked in, losing ownership of data and paid work, and being unable to adjust or leave. These inputs let Claude pick out what matters most for this company.

**The redline.** Claude returns a redlined contract, a version marked with tracked changes and margin comments that give both the edit and the reason for it. In this example it makes 19 edits. It removes an auto-renewal clause that would have bound the company for 2 more years, caps previously unlimited liability at 12 months of fees, and adds 30-day termination for convenience with a pro-rated refund.

**The overview.** To see every proposed change in one view, the lead writes:

```
Create a comparison table showing their original terms, our requested
changes, and business impact for each item. Organize by priority so I
know what to push hardest on and where we can be flexible.
```

**The approach to the vendor.** A last follow-up turns the markup into a negotiation strategy:

```
Based on the edits, create a negotiation email that's collaborative but
clear about our requirements. Prioritize the edits by what matters most,
explain why we need each change, and suggest compromise language where
we have flexibility.
```

All three steps take place in one continuing conversation, and both follow-ups build on the edits in the redline.